**Search results hold only names, yet Claude sees whole definitions**

A tool search response from the Claude API lists discovered tools by name alone, which can suggest that the application must look up each schema and insert it. It should not. Claude 4.5 and later models receive the full definitions automatically, on the condition that the request's `tools` parameter contains a definition for every matching tool. The mechanism is server-side expansion of `tool_reference` blocks, the name-only pointers that a search returns.